Setting `strict: true` on a tool and requesting JSON that matches a schema have the same data retention treatment on Claude Platform, because both go through one grammar pipeline. In each case the JSON schema alone is cached, for as long as 24 hours after it was last used, and neither prompts nor Claude's outputs are kept. Covered Models are subject to restrictions. The zero data retention (ZDR) eligibility of structured outputs is therefore listed as qualified.